Reading what was said in a Claude Code or Cowork session on a user's machine takes the session's ID and a Compliance Access Key scoped to `read:compliance_user_data`. Only Claude Enterprise organizations have access, and some product coverage is in beta. The key goes in `x-api-key`, the `anthropic-version` header is `2026-10-21`, and the request targets the Compliance API's local session messages endpoint. Here it is in cURL with an example ID:

```bash
curl --fail-with-body -sS \
  "https://api.anthropic.com/v1/compliance/apps/sessions/local/clls_01HxKpLmNoPqRsTuVwXyZaBc/messages" \
  -H "x-api-key: $ANTHROPIC_COMPLIANCE_ACCESS_KEY" \
  -H "anthropic-version: 2026-10-21"
```